**What was Ramp doing with Claude Code for on-call and incidents?**

At the time of Anthropic's customer story, Ramp, the financial operations platform, was building specialized incident management tools. The approach connects Claude Code to Ramp's observability stack, with Datadog and Sentry named as examples. Claude Code integrates with Model Context Protocol (MCP) servers for this work. When an incident occurs, Claude Code autonomously aggregates logs, error reports and system metrics, so engineers quickly get consolidated, relevant information. Early observations suggested the integration could cut initial incident triage time by up to 80%.